**Claude Enterprise MCP tunnel, release older than 3.0.0. How do I get the CA fingerprint?**

Ask your Anthropic account team. On a release before 3.0.0, they are the route to the fingerprint of your certificate authority (CA), rather than the `openssl` commands used on release 3.0.0 or later. Revoke no certificate until you have the fingerprint from them. It is what identifies the CA that an install depends on, and revoking a CA still in use makes that install's requests fail immediately, until an Owner adds the CA again or you replace it.